Which tool should an administrator use to configure Claude in Slack? If Terraform is already in use, manage Claude Tag with it and skip direct API calls. Otherwise, consider the goal. Silencing or enabling Claude in one channel, aligning behavior across a workspace's channels, requiring approval before Claude answers in a channel, and storing Slack configuration in a repository are all reasons to adjust Claude Tag settings. The beta Claude Tag API, for Claude Enterprise organizations only, makes those changes.